An auction-listing generator falls back through a chain of backup models whenever its first choice errors out. During an incident review, the developer finds that every backup failed as well. The chain, running on the Claude API, was all Claude 4-generation IDs.

Four models of that generation are Retired on Anthropic-operated platforms, so requests to them fail:

| Model | Deprecated | Retired |
| --- | --- | --- |
| `claude-sonnet-4-5-20250929` | September 30, 2026 | November 30, 2026 |
| `claude-opus-4-1-20250805` | June 5, 2026 | August 5, 2026 |
| `claude-opus-4-20250514` | April 14, 2026 | June 15, 2026 |
| `claude-sonnet-4-20250514` | April 14, 2026 | June 15, 2026 |

On the Claude API, the Messages API answers these with a 404 `not_found_error`. The chain should be rebuilt from active models; `claude-sonnet-5-6` is the recommended replacement for Claude Sonnet 4.5. Partner-operated platforms keep separate schedules.